**Am I right that Pacific Community Ventures wants its worker feedback research to influence funders and policy makers, and not only individual shop owners?**

You are. CEO and President Bulbul Gupta said in June 2026 that Pacific Community Ventures (PCV) wants to give small business owners a feedback loop, with their consent and their workers' consent. Once PCV knows what is and isn't working, it aims to shape the ecosystem that shows up for those owners: capital providers, technical assistance providers, policy makers and other funders. Gupta called this an "amplifier effect" and said the work is meant to shape an ecosystem with research-driven insights.